A Claude Max subscriber who has paid for 14 months can restore spent Fable usage three times under the Claude Fable 5.2 launch offer that starts November 9, 2026, while one who has paid for four months can do so once. The tiers are one for under six months, two for six to 12 months, and three for over 12 months. They apply equally to Ultra plans and to premium seats on Team and legacy seat-based Enterprise plans, though not to HIPAA-ready Enterprise plans. Each such restoration is called a Fable limit reset.